The error code `skill_name_taken` accompanies a `409` from `POST /v1/organizations/plugins` in the Plugins API for Claude Enterprise organizations. It appears when two conditions hold together: the new plugin is headed for the library marketplace (the default when `marketplace_id` is omitted), and one of its skills uses the name of an organization skill. Either rename the plugin's skill, or remove the organization skill in claude.ai.